**What do I actually get with Interior Design AI if I add it to Claude?**

Two components are listed on the Claude marketplace page for Interior Design AI. The first is a connector named Interior Design AI Megascenes, and the service it connects to is megascenes.com. The second is a skill named `room-plan-composition-megascenes`, whose description tells Claude when to use it and what to do. The skill covers requests for a finished top-down room plan, which gets created with MegaScenes. Both pieces belong to a plugin that describes itself as a room plan studio.